**Questions and Answers About Higgsfield AI**

Higgsfield AI is an AI creative production platform offered on the Claude Marketplace. The answers below reflect the claims in its listing there.

*What is Higgsfield Supercomputer?*
It is a part of Higgsfield that is powered by Claude. The listing says that it "helps you work through creative decisions and put your ideas into production."

*What does a marketer need in order to start making campaign content?*
Either a product image or a URL is enough as a starting point. Higgsfield can turn one of these into video ads and social content.

*Can one product be presented differently to different groups?*
Yes. Users can make variations aimed at different audiences and different channels.

*What happens when a team needs to produce much more content?*
Higgsfield supports growing content demands with dedicated GPU (graphics processing unit) capacity. Under the heading "Scale your production", the listing describes this capacity as giving a team room to turn out more ads and creative variations across campaigns.

*Where can an organization buy Higgsfield AI?*
It is available through the Claude Marketplace.

*Can existing Anthropic arrangements be used for the purchase?*
If an organization has an existing Anthropic commitment, it can apply that commitment to Higgsfield AI on the Claude Marketplace.